# Testing Claude API code in Rust with a mock client

Code written against the Anthropic Rust SDK (beta) can be tested with prepared responses. Enable the mock first:

```bash
cargo add anthropic --features test-util
```

The type is `MockHttpClient`, found in `anthropic::transport::mock`. A test has three phases. You queue a response with `push_message()`, run the call through the client that `api.client()` returns, and check both the result and the request that the mock recorded.

The example below applies this to `extra_field()`, the method for sending a request parameter that the SDK has no type for. Here `new_parameter` stands in for a real parameter name:

```rust
use anthropic::{
    transport::mock::MockHttpClient,
    types::messages::{Message, MessageCreateParams, MessageParam, Model},
};

#[tokio::main]
async fn main() -> anthropic::Result<()> {
    let api = MockHttpClient::new();
    api.push_message(Message::mock("Hi!"));

    let question = MessageParam::user("Hello, Claude");
    let params = MessageCreateParams::builder()
        .model(Model::ClaudeOpus5_6)
        .max_tokens(1024)
        .messages([question])
        .build();
    let params = params.extra_field("new_parameter", true);
    let message = api.client().messages().create(params).await?;

    assert_eq!(message.text(), "Hi!");
    assert_eq!(api.last_request().json()["max_tokens"], 1024);
    println!("{}", api.last_request().json()["new_parameter"]);
    Ok(())
}
```

`Message::mock("Hi!")` creates the canned reply, and the first assertion confirms that the caller received it. `api.last_request().json()` exposes the recorded request as JSON, which lets the second assertion verify that `max_tokens` went out as 1024. The final line indexes the same JSON by the extra parameter's name. That view is useful for untyped parameters in particular, because their names are plain strings in your code.